The week before a trade show, a developer of a wedding-planner assistant considers publishing early "just to get in the approval queue," expecting the app to stay closed while someone checks it. Her company is on invoiced billing: Anthropic invoices it for API usage, and it doesn't purchase prepaid credits.

That plan would open the app early. The assistant is a Linked billing app, a Claude Platform OAuth app (beta) that customers link their organizations to. Ordinarily, Anthropic reviews such an app, and its status reads **In review** in the meantime. An app from an organization with invoiced billing isn't reviewed, so it's live as soon as it's published, and any eligible customer can link to it. To open on the show's first morning, she keeps the app in testing until then, clicks **Publish app** in the Claude Console, and clicks **Publish app** in the dialog box.